Because her company's staff use MacBooks, an IT technician named Hana is about to pick the iOS / macOS card in Entra while setting up browser login for Claude's access to Microsoft 365. That is the wrong card.

For browser sign-in with the local Microsoft 365 connector in Claude Desktop on 3P, she opens the Entra app's **Authentication** page, goes to the **Redirect URI configuration** tab, and selects **Add redirect URI** (**+ Add a platform** on older portal versions). She chooses **Mobile and desktop applications**, the Windows, UWP, and Console card. The suggested redirect URIs stay unchecked. In **Custom redirect URIs** she enters `http://localhost` and selects **Configure**.

With that URI, Microsoft Entra redirects to a listener on the device itself during browser sign-in, so the response never leaves the machine.